**Q: Claude Code doesn't show me its desktop notification when the terminal has focus or I'm typing in it. I'd rather get it regardless. And would the same fix apply to my phone?**

For the desktop, set the environment variable `CLAUDE_CODE_DISABLE_NOTIFICATION_PRESENCE_CHECK` to `1`, available in Claude Code v2.1.193 or later. The desktop notification from the `PushNotification` tool then keeps arriving even while you're typing in the terminal or focused on it.

```bash
export CLAUDE_CODE_DISABLE_NOTIFICATION_PRESENCE_CHECK=1
claude
```

Your phone is a different matter. Anthropic's servers can still suppress the tool's mobile push when they detect that you're active, even with this variable set.